**Training materials or specialized employees?**

When the goal is an independent worker that owns a particular workflow and has its own context and tool permissions, Anthropic points to a subagent, which it likens to a specialized employee. When the goal is know-how that every Claude instance can pick up, improving a specific task in any conversation, Anthropic points to a Skill, which it likens to training materials. The two analogies come from the answer on choosing between Skills and subagents in the guide "Skills explained," dated March 5, 2026.